**Could the pass/fail scoring itself be why my Claude API eval can't separate two configurations?**

It can contribute. Swapping a binary metric for a pairwise one (comparing two outputs against each other) or a continuous one (a graded score) is a recognized way to raise an eval's resolution, its ability to see a difference of the size you care about. It isn't the first thing to try, though. In order of cost it ranks third, behind more repetitions per case and then more cases. If an LLM judge makes the pairwise comparison, guard against position bias: randomize the A/B order per case, or score both orders and average them.